An edited plan can steer the synthetic test cases that Claude generates in the Claude Cookbook's Python notebook. The plan is the analysis of the template and its variables that normally precedes a test case. The edited text, wrapped in its own `<planning></planning>` tags, goes into the user message after "Use exactly this plan instead of writing your own <planning>:" and before "Then output the <variables> block." It reaches the `get_test_data` helper through the `custom_planning` argument.

```python
plan = "<planning>\n" + edited_plan + "\n</planning>"
result = get_test_data(prompt_template, USER_EXAMPLES, custom_planning=plan)
```